**Q: I'm writing setup notes for our PHP, Ruby and Rust folks who want Claude on the `bedrock-mantle` endpoint. Is the plain Anthropic SDK install enough?**

Each of the three needs a bit more for Claude in Amazon Bedrock. PHP pairs the Anthropic SDK with the AWS SDK for PHP:

```bash
composer require anthropic-ai/sdk aws/aws-sdk-php
```

Ruby adds `aws-sdk-core` next to the `anthropic` gem, with one command each:

```bash
bundle add anthropic
bundle add aws-sdk-core
```

Rust takes a different route. It turns on the `bedrock` feature of the `anthropic` crate and brings in `tokio` with two features:

```bash
cargo add anthropic --features bedrock
cargo add tokio --features macros,rt-multi-thread
```

In short, the extra piece is an AWS library for PHP and Ruby, and a feature flag plus `tokio` for Rust.